Where sandboxes will run, and whose code should pick up work, decides how to set up one sandbox per session for self-hosted Claude Managed Agents (beta). Wanting your own program to claim work and start each sandbox points to the SDK poller. Leaving the claiming to the `ant` CLI while you supply only the launch logic, for any platform, means a spawn script. Having pods started for you on a Kubernetes cluster, as long as the agent needs no custom tools, calls for the Helm chart and its Anthropic-built dispatcher.